**Q: What basic security and documentation habits should I follow when my Claude Code plugin bundles an MCP server?**

Three habits appear in the best practices of the plugin-dev plugin's mcp-integration skill. The first is to use secure connections, HTTPS or WSS (secure WebSocket), and not plain HTTP: the skill approves `"url": "https://mcp.example.com/sse"` and rejects `"url": "http://mcp.example.com/sse"`. The second is never to commit credentials to git; for tokens, the skill advises environment variables. The third is documentation. List the environment variables that the Model Context Protocol (MCP) server requires, which the skill's workflow places in the README, and do not forget to document the setup itself.